A developer logging stream events for a crossword-clue generator on Claude Opus 5.6 sees reasoning blocks show up, although her request never asked Claude to reason. She suspects a stray configuration value.

Nothing is misconfigured. In the Claude API, on Claude Opus 5 and later and Claude Sonnet 5 and later, leaving out the `thinking` parameter entirely gives adaptive thinking, the mode otherwise requested with `thinking: {type: "adaptive"}`. This Python SDK request therefore runs with adaptive thinking:

```python
with client.messages.stream(
    model="claude-opus-5-6",
    max_tokens=64000,
    messages=[{"role": "user", "content": "Write a clue for ORBIT"}]
) as stream:
    for event in stream:
        if event.type == "content_block_start":
            print(event.content_block.type)
```

Her event handler should allow for blocks of type `"thinking"` alongside `"text"`. To read the reasoning on these models, she has to pass `thinking={"type": "adaptive", "display": "summarized"}`, since thinking text is empty by default.